Base64 as the sole image source, combined with a request size limit below the Claude API's, shapes how a developer prepares pictures on one of the two Google Cloud offerings. Every image is embedded in the request, and that request has less room than it would on the Claude API. All Claude models still accept images through the Messages API. The offering with these vision terms is Claude Models on Google Cloud (Google managed).